Three earlier Claude Sonnet versions have their own model IDs on the Claude API. Claude Sonnet 5.5 uses `claude-sonnet-5-5`, Claude Sonnet 5 uses `claude-sonnet-5`, and Claude Sonnet 4.6 uses `claude-sonnet-4-6`. Each ID is chosen when a request names that version, whereas an unversioned "sonnet" resolves to `claude-sonnet-5-6` (Claude Sonnet 5.6).